A commercial counsel at a furniture manufacturer has three tasks on his list this week: a reseller's paper to read, a check of how far a hosting contract departs from the company's usual terms, and a call on Friday where he needs to know which changes to insist on and where he can give ground.

All three match the stated uses of the review-contract skill in the Legal Productivity Plugin, found in Anthropic's anthropics/knowledge-work-plugins repository. Its description names reviewing vendor or customer agreements, clause-by-clause analysis against standard positions, and preparing a negotiation strategy with prioritized redlines and fallback positions. Redlines are proposed edits to the contract text, and fallback positions are the terms to retreat to if a first request is refused. The skill does not give legal advice, so a qualified legal professional should review its analysis.